Comparing specific design choices against each other takes 1-4 weeks and a sample large enough to reach statistical significance, according to the user-research skill in Anthropic's Design plugin. No set participant count is attached to this method, which is A/B testing. The other five methods in that skill's table all carry numeric sample sizes, such as 5-8 for user interviews and 100+ for surveys.